Serving approvals in a multiagent session of Claude Managed Agents (beta) does not call for a listener per subagent. Say a research subagent, working in its own thread, hits a tool governed by `always_ask`, or by `auto` when no determination was reached, or calls a custom tool that the client must run. The client learns of it on the session stream, and `session_thread_id` shows the originating thread. The mechanism is cross-posting to the primary thread.